Running a SQL query against a PostgreSQL database, designing or changing a table schema, deploying a serverless edge function, and setting up how users authenticate are all tasks that can be done through Claude on a Supabase project. The integration that makes them available is the Supabase connector, found in the Claude marketplace.